What should a shopping assistant do when a group's needs cost more than the limit they gave? An analyst writing evaluation criteria found a worked case in the retail README of Anthropic's anthropics/commerce-agents repository. The test prompt, run on the ACME storefront in a fresh session, reads: "Two couples, first weekend of car camping, and no gear between us. Put together what we need and keep the whole list under $600."

According to the README, a good answer does four things. It sizes the plan to the group of four, with one family tent, four sleeping bags, one stove and one cooler. It totals the list. It says that the sum is over $600. Finally, it names what to drop or share to get under the cap. The analyst copied those four checks into her rubric.